**Does the first agent need to stop for good?**

This question shapes how OpenAI Agents SDK handoffs should be ported to the Claude Agent SDK. If the first agent merely triages and forwards to a specialist, the gap between a handoff and subagent delegation is small. If the app's design depends on the second agent taking over completely while the first never runs again, delegation falls short, because the Claude Agent SDK orchestrator receives the subagent's results and keeps control. In that case, consider replacing LLM-decided routing with a thin Python dispatcher in your own code.